A systems administrator has been asked to run a Claude browsing demo on a team machine. Before agreeing, he wants to know what runs inside the container and how anyone can watch the browser.

In Anthropic's claude-quickstarts repository, `browser-use-demo` runs in one Docker container with five layers. At the top is a Streamlit interface, where the user interacts. Below it are the Claude API and the browser tool, through which Claude controls the browser. The third layer is Playwright with Chromium, which performs the browser automation. Fourth is an XVFB virtual display, and last is a VNC/NoVNC server that provides visual access.

The main Streamlit UI is at http://localhost:8080. He can see the browser through NoVNC at http://localhost:6080, or connect any VNC client to localhost:5900.